**What `gen_ai.conversation.id` identifies**

*I assumed `gen_ai.conversation.id` was the session ID on Claude Managed Agents spans, but filtering on it returns only part of the session. Why?*

That attribute holds the session thread ID, so filtering on one value returns a single thread. A session can have several threads when multiagent orchestration is on, which explains the partial result. The attribute is the right choice when one thread is what you want: group the OpenTelemetry spans by `gen_ai.conversation.id`, then sort them by start time, and the thread reads as a transcript. For the entire session with all of its threads, group by `anthropic.session.id` across traces instead.